**`input_tagging`, prompt caching and token counts**

`input_tagging` makes the Claude apps gateway add input tags for an Amazon Bedrock guardrail, on a gateway server running Claude Code v2.1.316 or later. Anthropic tested its effect on caching and tokens. In that testing, a tagged session kept its prompt cache reads from one prompt to the next, and the tags added no input tokens.